**Tracing server tools and agent toolset tools**

Who executes a Managed Agents agent toolset tool depends on the setup. The Claude API does it by default, while in a self-hosted sandbox the job falls to the environment worker. Either way, each use of such a tool has an OpenTelemetry span with the same prefix that server tools on the Messages API get. That span name is `anthropic.tool_use` followed by a space and the tool's name, written `anthropic.tool_use <tool>`.